Which directory groups did a member gain or lose the right to run Smart Reports on? The Claude compliance activity feed (`GET /v1/compliance/activities`) answers this on each `claude_insights_resource_access_updated` event, the record of a change to one member's delegated reporting scope. Groups and their direction of change are split across two optional string arrays. Groups newly included in the member's scope appear in `added_scim_group_ids`, while groups dropped from the scope appear in `removed_scim_group_ids`.